An electrician who owns his own business spends his evenings on paperwork: sorting card charges, checking his accounts against the bank, keeping track of supplier bills, and chasing customers who have not paid. He would hand this off, but he does not want anything written into his books that he has not seen.

The QuickBooks in Claude plugin, built by Anthropic in partnership with Intuit and launched on December 8, 2026, covers these four jobs. A business owner can ask Claude to categorize transactions, reconcile accounts (match the books to bank activity), manage bills, and draft reminders for overdue invoices. Claude does the work, and the owner reviews and approves the changes before they are saved. The electrician therefore sees each proposed change first and decides whether it goes into QuickBooks.